A union building representative at an elementary school keeps getting the same question from coworkers: did any teachers' organization have a hand in how this new AI tool treats student information? For Claude for Teachers, Anthropic's free offering for US K-12 educators and districts, Anthropic points to the American Federation of Teachers (AFT). Anthropic says the product is informed by the AFT Gold Standard and built to the privacy standard that the AFT set for student data protection. A statement that Anthropic published alongside this claim describes the Gold Standard as one "that sets out industry best practices for safety and privacy in K-12 education." The representative can pass this along as Anthropic's own description of the product.